**Three checks before the second Python request**

Continuing a paused turn in Python depends on three questions. Is the stop type one of `max_tokens`, `server_timeout` or `pause_turn`? Is a token available? Did any block complete? The function below answers them for `paused`, the final message of a first request sent with the same model, `max_tokens` and `messages`:

```python
def resume_once(client, messages, paused):
    details = paused.stop_details
    if not details or details.type not in ("max_tokens", "server_timeout", "pause_turn"):
        return None
    resumption = details.resumption
    if not resumption or resumption.type != "available":
        return None
    if paused.content:
        messages.append({"role": "assistant", "content": paused.content})
    with client.beta.messages.stream(
        model="claude-opus-5-6",
        max_tokens=32768,
        messages=messages,
        resumption={"type": "enabled", "token": resumption.token},
        betas=["resumption-2026-10-08"],
    ) as stream:
        return stream.get_final_message()
```

It handles the turn's first pause under Resumable Messages, the Claude API beta; later pauses add blocks to that same `assistant` message.